SEP-986 (created 2025-07-16) suggests how a reference implementation of its Model Context Protocol (MCP) tool name format could work. The MCP core library can be updated to enforce the name validation rules at registration time. Existing tools can be updated to provide aliases for their new conforming names, with warnings for deprecated formats. This is described as a possibility rather than as completed work, and the current MCP specification is authoritative over the historical proposal.